# Questions and answers on scope and enforcement in anthropics/k12-teacher-skills

Anthropic publishes the agent skills for Claude for Teachers in the GitHub repository anthropics/k12-teacher-skills. These answers describe how that repository's Code of Conduct is applied.

**Where do the rules apply?**
They apply in all project spaces. Issues, pull requests and discussions are named, along with any other communication channels associated with the project.

**Do the rules stop at the project's own channels?**
No. An individual who is representing the project in public spaces is also bound by the Code of Conduct.

**Whom should a participant contact about a problem?**
The address is support@anthropic.com. It is given for anyone who experiences unacceptable behavior and for anyone who witnesses it.

**What can happen to someone who violates the Code of Conduct?**
Three outcomes are listed: a warning, a temporary ban, or permanent removal from project participation. The wording is that violators "may be" warned, banned or removed.

**Who decides on the outcome?**
The project maintainers do. The consequences are applied "as determined by the project maintainers."

**Are maintainers themselves subject to it?**
Yes, in two ways. A maintainer who does not follow the Code of Conduct may face the same consequences as any other participant, and so may a maintainer who does not enforce it.

**Where does the text come from?**
Its attribution states that it is adapted from version 2.1 of the Contributor Covenant.